A self-hosted environment, in the Claude Managed Agents self-hosted sandboxes examples, is a work queue. The user's own compute claims sessions from that queue, a session being a run of an agent that persists files, tool state and conversation across turns. When the examples left the anthropics/claude-cookbooks repository for anthropics/claude-quickstarts, six things changed, but this basic shape was not one of them.